**Q: Just checking before I build my layout with `@zoom/videosdk-react`: even a single video tile has to sit inside the container component, yes?**

Correct. `VideoPlayerComponent` renders an individual participant's video stream, taking that participant through its `user` prop. The React Hooks reference in the Zoom plugin for Claude calls `VideoPlayerContainerComponent` the required container for video players and says it must wrap all `VideoPlayerComponent` instances, so one tile needs it as much as a full grid does. The participants come from the `useSessionUsers()` hook, and the reference's example sizes the container with a `style` prop:

```tsx
const participants = useSessionUsers();

<VideoPlayerContainerComponent style={{ width: '100%', height: '400px' }}>
  {participants.map(participant => (
    <VideoPlayerComponent key={participant.userId} user={participant} />
  ))}
</VideoPlayerContainerComponent>
```